**Requests that slip past a bundle's limits**

Some hosts treat a request differently from how it looks: they ignore `;` parameters or letter case, or they obey a `_method` parameter or an `X-HTTP-Method-Override` header. Such a host may carry out something you meant to disallow for Claude Code sessions. The defenses are to restrict what each credential may do at the service, to list just the needed paths (not to block a portion of a prefix), and, where sessions use the self-hosted Agent Proxy (public beta), to strip override headers as well. These steps back up the method and path limits of a Claude Tag bundle.